# Reply to a colleague: "How do I send the advisor a question?"

Hi Priya,

You asked where the question goes when the executor model consults the advisor model through the advisor tool in the Claude Messages API (beta, header `advisor-tool-2026-03-01`). The call has no slot for one. Here is a shortened assistant message from a run with Claude Opus 4.8 as the advisor:

```json
{
  "role": "assistant",
  "content": [
    {"type": "text", "text": "Let me consult the advisor on this."},
    {"type": "server_tool_use", "id": "srvtoolu_abc123", "name": "advisor", "input": {}},
    {
      "type": "advisor_tool_result",
      "tool_use_id": "srvtoolu_abc123",
      "content": {"type": "advisor_result", "text": "Use a channel-based coordination pattern..."}
    },
    {"type": "text", "text": "Here's the implementation..."}
  ]
}
```

Look at `input` on the second block. It is `{}` on every call, so the executor can't hand the advisor anything that way. The server assembles the advisor's view from the transcript: your system prompt, the tool definitions, earlier turns and tool results, and the executor's text so far in the turn. Don't count on the executor's thinking blocks reaching it.

The four blocks also show how to read a response: executor text, the call, the result, and then executor text that carries on with the task. You pair the call with its result by matching `id` to `tool_use_id`.

For your next request, pass the `advisor_tool_result` block back exactly as it arrived. That holds for the plaintext advice above and for the encrypted advice that an advisor such as `claude-opus-5-6` returns. You never decrypt anything, since the server does that for the executor.

Best,
Tomás